**The `when` field of a Claude Code plugin monitor**

`when` is the optional field that sets the start time of a monitor, a persistent background command declared by a Claude Code plugin. It has two forms. `"always"` starts the monitor at session start and on plugin reload, and it is the default when the field is absent. `"on-skill-invoke:<skill>"` holds the monitor back until the first time the named skill runs.

```json
"when": "on-skill-invoke:deploy"
```